**Listing skills from a Terraform configuration**

To read a list of skills into Terraform, a configuration that uses Anthropic's public-beta provider (`anthropics/anthropic`) declares the `anthropic_skills` data source. The result arrives in an attribute called `items`, whose type is Attributes List and which cannot be set by the user. No argument is required, so an empty block is valid. When a narrower result is wanted, the block accepts `max_items` and `source`, its only two optional arguments.

```hcl
data "anthropic_skills" "all" {}

output "skills" {
  value = data.anthropic_skills.all.items
}
```